Priya runs IT for a logistics firm that uses Claude Enterprise. She wants her deputy to handle administration fully, yet she also wants the deputy held to the same approved list of models and connectors as the rest of the operations team.

Anthropic announced a setting for this on October 20, 2026: Owner access, in beta on Claude Enterprise. It gives a custom role an Owner's full admin permissions, while that role still governs which models, connectors, and features its members use.

To set it up, Priya opens Organization settings > Roles, goes to the Permissions tab of the deputy's custom role, and turns on Owner access. People in that role's groups then get full admin access under the rest of the role's limits. The setting applies to members whose role is set to Custom, and it doesn't cover what only the Primary Owner can do.